Fifty minutes per request and 500 MB per body are the allowances that an operator's proxy has to grant file uploads on self-hosted Claude Managed Agents. A single upload can be big and can take a long time to arrive, which is the reason for both figures. They apply to `POST /v1/files`, the upload call of the Files API, a preview feature on self-hosted servers. When reviewing a proxy configuration, check the size cap and the duration cap for that path separately, then confirm that buffering is disabled and that the idle timeout exceeds 10 minutes.